**To check that yesterday's tagging run worked, do I query each tag key separately?**

One read per project is enough, and it takes only the project ID. In the Python SDK, using the beta Admin API for Claude Enterprise project tags:

```python
client = anthropic.Anthropic()

project_tags = client.beta.organization.apps.projects.tags.retrieve(
    "claude_proj_01KGp4eZNug9ri4kE35RSppq"
)

for key, value in project_tags.tags.items():
    print(f"{key}: {value}")
```

The result has the same `project_tags` form that an update returns, with `claude_project_id` and a `tags` map from tag key names to values. A claude.ai project with no tags comes back with `tags` equal to `{}`, so the loop prints nothing. The call suits both confirming a change and seeing what a project has before you make one. Your Enterprise Admin API key needs `read:project_tags` for it.